**Four assumptions to drop when sending untyped data with the Anthropic TypeScript SDK**

The types in `@anthropic-ai/sdk` describe the documented Claude API. Developers who step outside them often bring along beliefs that don't match how the SDK behaves.

**"The SDK rejects a request that doesn't fit its type."** It doesn't. No runtime check compares a request with its TypeScript type. Responses are treated the same way: properties that the types don't list are neither validated nor removed.

**"So any extra parameter reaches the API."** Usually an extra parameter travels in the query of a `GET` request or in the body of a `POST` request. Two kinds of call lose it with no error: `DELETE` requests, and methods that define no query or body parameters, such as `client.messages.batches.retrieve()`. On those calls, put the value in the `query` or `body` request option, which goes in the last argument:

```typescript
await client.messages.batches.retrieve(id, {}, { query: { baz: "value" } });
```

**"The `query` option merges with what the method sends."** It takes the place of the method's query parameters. Whatever the method would have sent has to be written into `query` as well. Headers have their own request option, `headers`, which adds them.

**"An endpoint with no SDK method needs a hand-written `fetch` call."** The client has a method for each of several HTTP verbs, including `client.get` and `client.post`. You give it a path and, where needed, `body` and `query`:

```typescript
await client.post("/some/path", {
  body: { some_prop: "foo" },
  query: { some_query_arg: "bar" }
});
```

Requests made this way still follow the options set on the client, retries included.